**The design-mcp-workflow Skill in the Zoom Plugin**

The anthropics/knowledge-work-plugins repository on GitHub includes a partner-built Zoom plugin, a Claude plugin for planning, building, and debugging Zoom integrations. One of its skills, design-mcp-workflow, designs a Zoom MCP workflow for Claude. In this setting, MCP is the route by which Claude or another MCP-capable client works with Zoom through tool calls, as opposed to relying only on deterministic API code.

The skill's frontmatter, the block of metadata at the top of its `SKILL.md` file, reads:

```
---
name: design-mcp-workflow
description: Design a Zoom MCP workflow for Claude. Use when deciding whether Zoom MCP fits a task, when planning tool-based AI workflows, or when separating MCP responsibilities from REST API responsibilities.
user-invocable: false
---
```

Three occasions for the skill appear in that description. A user may need to decide whether Zoom MCP suits a task, may be planning an AI workflow built on tools, or may need to sort out which responsibilities belong to MCP and which belong to the REST API. The frontmatter also sets `user-invocable` to `false`. The body of the skill states the trigger more generally: it applies when the user wants Claude, or a different client that supports MCP, to interact with Zoom via tool calls instead of only deterministic API code.

Five topics make up the skill's coverage:

- MCP fit assessment
- REST API vs MCP boundaries
- Hybrid architectures
- Connector expectations
- Whiteboard-specific MCP routing

The first two topics match occasions named in the description, since judging fit and drawing the line between REST and MCP are both listed there. Hybrid architectures concern designs that draw on MCP and the REST API together, and Whiteboard is the one Zoom surface that the list names.